**Q: I keep seeing something called CiteLLM mentioned alongside Claude. What is it, and where do I get it?**

CiteLLM is a connector, an add-on that gives Claude a set of extra tools, and it is listed in the Claude marketplace on claude.com. Its marketplace page has an "Add to Claude" link for adding it. CiteLLM describes itself as "the verification layer for answers from your PDFs." In practice, according to its listing, that means answers Claude gives about a PDF come with a citation to the page and passage they came from, highlighted in an interactive viewer, so that each answer can be checked against the original document.